**Q: For uploads in the browser toolset, my `file_upload` method is getting different paths from the ones in the model's `tool_use` block. Which set does `confirm` see?**

It sees the same set as your method. For the `file_upload` member of the beta browser toolset (`browser_toolset_20260801`) in the Anthropic TypeScript SDK, both `confirm` and your driver's member receive the `paths` and `document_ids` that your file policy returned, not the ones the model sent.

The order of the hooks explains it. The SDK runs your `filePolicy` on `file_upload` first, then your `confirm`, and then the call reaches the driver. If your policy returns different values, those are the values shown to `confirm` and passed to your `file_upload` method.